An unexpected request to sign in again can follow when Claude Code, seeing an expiry 401 from a Ruby script that uses the `anthropic` gem (through at least 2.22.0), tries to renew the `ant` sign-in on its own. With the Bash sandbox on, that run has no way to store the new token. Handing the step to the user avoids the problem. At the Claude Code prompt the user enters `! ant models list`, falling back to `! ant auth login` if that command fails.